Your AWS administrators might tighten an organization policy a week after your Amazon S3 bucket passed its storage test. Anthropic can then refuse the bucket when you first select it for an Enterprise Frontier Safeguards (beta) workspace and save. Edits to bucket settings, IAM roles, or the bucket's KMS key can have the same result. So can use of part of the setup by a different Anthropic organization, or its use of your AWS account if your role names are fixed. The reason is that this first save reruns the checks from **Test setup**.